**`cma-egress-gateway-key` has to exist in two namespaces. Do I generate a separate random value for each?**

No, generate one value and store it twice. For the egress gateway of self-hosted Claude Managed Agents on Kubernetes, the gateway key comes from a single run of `openssl rand -hex 32`. That same value becomes a generic secret named `cma-egress-gateway-key`, under the key `gateway-key`, in both the `cma` and `cma-server` namespaces:

```bash
GATEWAY_KEY=$(openssl rand -hex 32)
printf %s "$GATEWAY_KEY" | kubectl -n cma create secret generic cma-egress-gateway-key --from-file=gateway-key=/dev/stdin
printf %s "$GATEWAY_KEY" | kubectl -n cma-server create secret generic cma-egress-gateway-key --from-file=gateway-key=/dev/stdin
unset GATEWAY_KEY
```

The shell variable carries the value to both commands, and the last line clears it. Use OpenSSL 3.0 or later, as for the rest of the install.